Five minutes is the time an app has to complete the token exchange in Zoom User Authorization OAuth, according to the OAuth flows guide in the partner-built Zoom plugin. For that reason the guide's advice is "Exchange immediately", and its example performs the exchange inside the `/callback` handler itself. The item with this 5-minute expiry is the authorization code, which arrives as the `code` query parameter on the callback.